**Did the tool refuse, or did the call never come back?**

Under heavy traffic, some calls to Marcus's shipping-quote MCP server fail. He can't tell whether his tool code is rejecting requests or the server simply isn't answering.

The MCP Inspector's load-test summary separates the two cases. `toolErrors` counts results that carry `isError: true`, which means the tool ran and reported a failure. `errors` counts calls that never produced a result at all, such as protocol errors, request timeouts or a dropped connection. `errorRate` adds both counts, divides by `requests` and rounds to four places.

```json
{ "requests": 41210, "toolErrors": 0, "errors": 23, "errorRate": 0.0006 }
```

In this excerpt no tool reported a failure, and 23 calls returned no result. Since `errorRate` combines the two kinds, Marcus reads the separate counts to see which one he has.